**Outcomes and subjective quality**

Outcomes, the grade-and-revise feature in the Claude Managed Agents beta, is not limited to checklist work. A grader agent compares the writer agent's artifact with your rubric and then passes it or returns a per-criterion list of gaps, and that loop can judge subjective quality as well. There is one condition: the rubric has to pin down the bar. Attention-to-detail and exhaustive-coverage tasks remain the clearest fit, while tasks that turn on judgment work when the rubric states the standard the artifact must reach.